**First time doing this. I registered our encryption key with Claude Platform and was about to attach it. Is there a test I should run in between, and how would I see what went wrong?**

Yes, validation is the middle step of the three Admin API calls for a customer-managed encryption key (CMEK). It matches the **Verify** action in the Claude Console. Pass it the external key ID from the create response, shown here in Python:

```python
import anthropic

client = anthropic.Anthropic()

validation = client.organization.external_keys.validate("ekey_<id>")

if validation.status == "failure":
    print(f"error: {validation.error}")
```

A passing key returns:

```json
{ "type": "external_key_validation", "status": "success", "error": null }
```

When `status` is `failure`, read `error` for the reason. Resolve it before attaching, because attaching a key to a workspace can't be reversed.